**Q: We stream responses from the Claude Messages API and treat status 200 as success. A failure would always show up as a 4xx status, right?**

Only if it happens early enough. On a streaming call to `POST /v1/messages`, the endpoint's specific error codes and their HTTP statuses apply when the API rejects the request before the stream starts. After streaming begins, the response status has already been sent as 200, so a later error travels inside the stream and has no status of its own.

Your client therefore has to watch the stream itself. To identify an error that arrives there, read `error.details.error_code` when the error has one, and fall back to `error.type` when it doesn't.